**Support queue: four tickets from a Microsoft Foundry customer using Claude**

Foundry offers Claude under two hosting options, Hosted on Anthropic and Hosted on Azure, so support asks which one a ticket concerns.

**Ticket 1: "Files API calls return 400."** The deployment is Hosted on Azure. The Files API, code execution, Agent Skills (Messages API) and programmatic tool calling are GA on Foundry only for Hosted on Anthropic deployments. The Claude API and Claude Platform on AWS also support all four. Moving to Amazon Bedrock or Vertex AI would not help, because neither supports them.

**Ticket 2: "Can we get dynamic filtering in web search?"** Not on Hosted on Azure, which takes the basic `web_search_20250305` and not the `_20260209` version; Vertex AI has the same limit. Web search itself is GA on every platform except Bedrock. Web fetch on Hosted on Azure is likewise limited to the basic `web_fetch_20250910`. It is GA on Foundry, the Claude API and Claude Platform on AWS, and absent from Bedrock and Vertex AI.

**Ticket 3: "Are message threads and the MCP connector available?"** Yes, both in beta, as on the Claude API and Claude Platform on AWS; Bedrock and Vertex AI have neither. Threads use beta `message-threads-2026-08-12`. Pairing a thread with server-side `fallbacks` is documented for the Claude API only.

**Ticket 4: "Where do we add a tracing destination?"** Foundry has none. OpenTelemetry API spans, which cover the Messages API and Managed Agents and are sent to destinations, are beta on the Claude API and Claude Platform on AWS only. A Foundry application can use SDK spans, which the SDKs emit inside the application and which are beta on all five platforms.